**Count and density features in Pathology Explorer**

`count_{cell_type}` and `global_density_{cell_type}` are slide-level features of Owkin's Pathology Explorer, the AI agent that Claude reaches through the Owkin connector. `count_{cell_type}` is the total number of cells of the specified type detected in the slide. `global_density_{cell_type}` is the density of that cell type per unit area of the tissue. Both exist for six cell types: lymphocytes, neutrophils, plasmocytes, fibroblasts, eosinophils and cancer cells.